**Telling the sandbox chart how a GKE cluster resolves names**

Wei looks after two GKE clusters at a fintech startup: an Autopilot cluster on default settings, and a new Standard cluster. Both will host self-hosted Claude Managed Agents sandboxes, and he hoped to copy one settings file between them.

The DNS line has to differ. The Helm chart `cma-sandboxes` has a setting, `gke.dns`, that follows the cluster's DNS setup. A cluster on Cloud DNS for GKE, which is the Autopilot default, sets:

```yaml
gke:
  dns: cloudDns
```

A Standard cluster on kube-dns that runs NodeLocal DNSCache sets:

```yaml
gke:
  dns: nodeLocalCache
```

New clusters run NodeLocal DNSCache by default from 1.34.1-gke.3720000. Wei confirms that his Standard cluster uses kube-dns with the cache, gives it `gke.dns: nodeLocalCache`, and puts `gke.dns: cloudDns` in the settings file of the Autopilot cluster.